A site reliability engineer lets an agent run shell commands on a staging machine. He wants to see each action and its arguments before it runs, not discover it afterwards in the output.

A `PreToolUse` hook in the Python Agent SDK (`claude-agent-sdk`) fits, because this callback is called before tool execution. Its input is a `PreToolUseHookInput`. The `tool_name` field (`str`) names the tool about to be executed, `tool_input` (`dict[str, Any]`) holds the tool's input parameters, and `tool_use_id` (`str`) uniquely identifies this tool use. His callback can pass its input to a small logger:

```python
def log_planned_call(hook_input):
    print(hook_input["tool_use_id"], hook_input["tool_name"], hook_input["tool_input"])
```

To limit the hook to shell commands, he puts the callback in a `HookMatcher` with `matcher="Bash"`. No tool response is available at this point, since the tool has not yet run.